List Academy Enrollments is an Organization endpoint in the Claude API that returns the Academy Enrollments of the organization's members. An Academy Enrollment is a record of one member's progress in one Claude Academy course. The endpoint uses the GET method, and its path contains no ID placeholders:

```
GET /v1/organizations/academy/enrollments
```